Noor operates the backend of a Zoom App across several servers and wants saved logins to clear themselves once they stop being valid, without writing a cleanup job.

The Redis example in the Zoom Apps security guide, part of the partner-built Zoom plugin (anthropics/knowledge-work-plugins), does this with the `ioredis` client:

```javascript
const Redis = require('ioredis');
const redis = new Redis(process.env.REDIS_URL);

async function storeTokens(zoomUserId, tokens) {
  await redis.set(
    `zoom:tokens:${zoomUserId}`,
    JSON.stringify(tokens),
    'EX', tokens.expires_in // Auto-expire with token
  );
}

async function getTokens(zoomUserId) {
  const data = await redis.get(`zoom:tokens:${zoomUserId}`);
  return data ? JSON.parse(data) : null;
}
```

Tokens are saved as a JSON string under the key `zoom:tokens:${zoomUserId}`, one key per Zoom user. The arguments `'EX', tokens.expires_in` make the entry expire automatically along with the token. When no entry exists, `getTokens` returns `null`.